A support engineer at a university is tracing one odd response that a researcher got in Claude Code. The request passed through the university's Claude apps gateway to Amazon Bedrock. He needs to find it in the gateway's log and then quote an identifier the provider will recognize.

Two additions in Claude Code 2.1.295 link these records. The gateway's successful inference responses gained a `request-id` header, so `request_id` in Claude Code telemetry matches the gateway's audit log. That gets him from the researcher's telemetry to the log entry.

The gateway's `inference` audit event also gained `upstream_request_id`. It holds the request ID from Amazon Bedrock, the Anthropic API or another upstream, meaning the provider behind the gateway, and it is meant for support cases. He copies that value into his ticket.